`run_morning_digest.py` is a script in Anthropic's commerce-agents GitHub repository, found at `merchant-agent/managed-agents/scheduled-digest/run_morning_digest.py`. It runs the merchant digest with no operator present. A run consists of one `MerchantAgent` turn on `merchant_agent_runtime`, which is the repository's Messages API runtime. That turn works over the mock merchant from the retail example and asks what needs attention today.

```bash
python merchant-agent/managed-agents/scheduled-digest/run_morning_digest.py --out digest.json
```